Should the developer of a ski-rental booking assistant create an encryption key by hand before linking a Google Cloud bucket to Claude? There is no need. For customer-owned storage in Enterprise Frontier Safeguards (EFS, in beta), the Terraform file downloaded from the Claude Console creates a Cloud KMS key with the `HSM` protection level and encrypts the bucket with it.

The developer's job is to make sure that the organization's key policies accept that key. Two of them matter:

| Policy | Requirement |
| --- | --- |
| `constraints/cloudkms.allowedProtectionLevels` | `HSM` is allowed |
| `constraints/gcp.restrictCmekCryptoKeyProjects` | The bucket's project is allowed |

At the rental company, the first policy leaves out `HSM`, so it has to be changed before the apply. The second already includes the project. After the edit, the developer allows up to 15 minutes for it to take effect.